**Decision Guide: Matching a Claude Code Problem to Its Remedy**

The recommendations below come from Anthropic's guide "Using CLAUDE.md files: Customizing Claude Code for your codebase" (November 25, 2025). CLAUDE.md is the file that gives Claude persistent project context. Some problems are solved inside that file, and others call for one of the three additional techniques the guide names: `/clear`, subagents and custom slash commands.

**Claude edits code before planning.** Define standard workflows in CLAUDE.md for each type of task. Unplanned changes create rework, since Claude might miss requirements, pick the wrong architecture, or break functionality that already works.

**Claude needs to understand a connected MCP server.** An MCP (Model Context Protocol) server extends Claude's capabilities. Document it in CLAUDE.md. The guide's illustrative Slack entry states where the server may post, which uses are intended, which are excluded, and what the rate limit is.

**You want to set permissions.** Consult the settings.json documentation at code.claude.com, which is where the guide directs readers on this topic.

**Claude loses focus in a long session.** Old file contents, outdated command outputs and tangential conversations fill the context window, and the guide says focus suffers as the signal-to-noise ratio falls. Keep context fresh by running `/clear` between distinct tasks.

**A new phase of work needs a different perspective.** Tell Claude to use a subagent, which keeps its own isolated context.

**You keep typing the same prompt.** Save it as a custom slash command.